Priya builds an internal assistant for a logistics company. Halfway through a conversation, users sometimes unlock a reporting toolkit, and her workaround is to end the session and start a new one with a longer plugin list.

The TypeScript Agent SDK can load the extra folder into the running session. For plugin folders that weren't in the `plugins` option at startup, she calls `reloadPlugins()` on the running query and passes them as `addPlugins`. That value is a list of `SdkPluginConfig` entries, and each `path` must be absolute. Claude Code loads the new folders and reloads the plugins the session already had, in a single pass.

```typescript
// q is the Query object that query() returned
await q.reloadPlugins({
  addPlugins: [{ type: "local", path: "/opt/assistant/plugins/reporting" }]
});
```

`addPlugins` needs Agent SDK v0.3.301 or later and Claude Code v2.1.301 or later.